**"Team" sounds like an organization tier to me, so our claude.ai Team plan should include the admin endpoints for usage reports, right?**

It doesn't. The Admin API isn't available to organizations on the claude.ai Team plan. The legacy Usage and Cost API is part of the Admin API, so its two endpoints, `/v1/organizations/usage_report/messages` and `/v1/organizations/cost_report`, are out of reach for a Team plan organization too.

The Usage and Cost API is supported for Claude Console organizations. If your company also has a Claude Console organization, you can use the Admin API with that organization and call these endpoints with its Admin API credentials.